Starting a piece of work at a desk and continuing it on a phone is possible when the same Claude is present on each device. Anthropic summarizes this with the phrase "Your work follows you." The product it describes is available on web, on desktop and on mobile, and its name is Claude Cowork, Anthropic's tool for handing tasks to Claude.